Claude Mythos 5.1 costs more per MTok (million tokens) than each of the four models it is compared with here.

| Model | Input / output base price |
| :---- | :---- |
| Claude Mythos 5.1 | $10 / $50 |
| Claude Fable 5.2 | $8 / $40 |
| Claude Opus 5.6 | $4 / $20 |
| Claude Sonnet 5.6 | $2 / $10 |
| Claude Haiku 5.5 | From $0.10 / $0.50 |

Requests sent through the Batch API are 50% off for input and output alike. Claude Mythos 5.1 is open to verified organizations only.